Whether a computer use request needs a beta header depends on the tool version, and the version can be dictated by the model. The toolset `computer_toolset_20260801` works without one. Four Claude models can't use that toolset for desktop control, however: Claude Opus 4.5, Claude Sonnet 4.6, Claude Opus 4.6 and Claude Opus 4.7. Their only route is an earlier tool version that does require a beta header, named `computer_20251124`.